Combining an automatic summary at a set token count with a summary triggered by your own code doesn't work on a single runner. In Claude's beta tool runner, the SDK helper that loops through tool calls, the automatic kind is configured by a `compact_20260112` entry in the `context_management` request parameter, and that entry's presence rules out the other kind. Decide up front between compaction at a token threshold and compaction on demand.